Average daily spend and lines per day are among the figures that Claude Code can show for each individual developer. An engineering leader looking for this per-developer view finds it under team insights. As Anthropic explains in the "Measuring ROI" chapter of "Scaling agentic coding across your organization", team insights sits inside Activity Metrics, which is Claude Code's own productivity tracking.